**Q: My SKILL.md just keeps growing and I'm starting to worry. How long is too long, and what do I do when I get there?**

The limit given by the skill-creator skill, part of Anthropic's financial-services repository, is 500 lines. It advises keeping the body of SKILL.md, a skill's main instruction file, to the essentials and under that length to minimize context bloat. When you approach the limit, split content into separate files. The guide calls one follow-up very important: reference each split-out file from SKILL.md and describe clearly when to read it. That way the reader of the skill knows the files exist and when to use them.